**Must reasoning be enabled before thoroughness can be tuned?**

It need not be. A Claude API response made up solely of prose or tool calls still consumes output tokens, and their number can be adjusted whether or not Claude thinks before answering. The reason is scope: the control covers all tokens in the response, and thinking is just one category among them when it is active. On supported models such as Claude Opus 5.6, this control is the effort parameter, which works with or without thinking.